**Q: So SK Telecom's In-Call Assist is a bot that answers the phone and talks to customers, right?**

No, In-Call Assist supports the human agent. As Anthropic's case study describes it, this Claude-powered solution from SK Telecom (SKT) does three things. It provides customer service agents with real-time document search and answers, it delivers relevant information automatically, and it reduces the cognitive burden on overwhelmed agents. That design matches SKT's stated approach of enhancing human capabilities instead of replacing them. In-Call Assist is one of two key solutions SKT deployed with Claude in Amazon Bedrock; the other, Post-Call Processing, automates routine work after a call.